An engineering manager looks at the token counts for his team's reporting agent and asks whether letting Claude process tool results in code would save enough to justify a rewrite. He wants a measured number, not a promise.

The feature in question is Programmatic Tool Calling (PTC) in the Claude API, where Claude writes code that calls tools inside the code execution environment. A Claude Cookbook tutorial published on November 24, 2025 ran the same team expense analysis both ways with `claude-sonnet-4-6`. Traditional tool calling used 110,473 total tokens. The PTC version used 15,919 tokens, a reduction of 85.6%. That figure came from one run against a mock API designed to need multiple invocations and return large results, so it describes that workload. The manager's agent is a good candidate if its tools also return bulky, metadata-rich data.